**Anthropic Ruby SDK 2.14.0**

Anthropic Ruby SDK 2.14.0 came out on 2026-11-24 with three API features. Two of them were Google-managed data controls: one set for Google Cloud projects and another for user profiles. The third feature was compliance support, which covered compliance review cases, notices and items.